**Sketch the wire traffic for me: what does the Claude SDK thread helper send on turn one compared with turn five?**

Turn one is a create request: the whole conversation, `system`, `tools`, and this field:

```json
"thread": {"type": "create"}
```

Turn five, like every later turn in normal operation, is a continue request. It holds only the messages added since the last response, omits `system` and `tools` because the thread keeps the values from the create request, and points at the previous response:

```json
"thread": {"type": "continue", "previous_message_id": "<previous id>"}
```

Message threads, which keep a conversation on the server for a short time, are in beta. The helper attaches the `message-threads-2026-08-12` beta header to each request that uses the thread, so you don't set it by hand.